**Do failed shell commands cost anything? I figured only successful output from Claude's bash tool counted toward tokens.**

Failures count too. With the bash tool on the Claude API, your application runs each command that Claude requests and sends the result back in a `tool_result` block. Three things consume tokens beyond the tool definition itself:

- Command output, from both stdout and stderr
- Error messages
- Large file contents

A short message such as `bash: nonexistentcommand: command not found` uses tokens, and so does a long stream of stderr or a big file printed to the terminal. All of this is separate from the definition's fixed overhead, which is 325 input tokens on Claude 4.7 and later models and Claude Mythos Preview, and 244 on Claude 4.6 and earlier models.